**How do I turn on eager input streaming when the Claude SDK tool runner builds my schema?**

*I use the tool runner, so I never write the tool JSON by hand. Where does the flag go in Python and TypeScript?*

The tool runner (beta) helpers accept it directly. `eager_input_streaming` makes the Claude API stream a user-defined tool's input as it is generated, without buffering each parameter first. In Python, pass it to the decorator:

```python
@beta_tool(eager_input_streaming=True)
```

In TypeScript, `betaZodTool()` and `betaTool()` take `eager_input_streaming` as an option from `@anthropic-ai/sdk` 0.136.0 onward. If you're on an older version, spread the helper's result and add the field yourself, where `{...}` stands for your existing tool definition:

```typescript
const tool = { ...betaZodTool({...}), eager_input_streaming: true }
```

Stream the request as well, because the flag is ignored on non-streaming requests.